Three or four pages are enough for Claude to read when it looks at a small business's website during onboarding. It starts with the homepage and adds the about, services or products, pricing, locations and contact pages, but only those that exist and that the homepage links to. Crawling the entire site is not the aim. These fetching instructions come from the website-research reference of smb-onboard, the onboarding skill in Anthropic's Small Business plugin.